The variance-flag threshold and the stale interval are two settings asked for in group 7 of the onboarding interview in Anthropic's Claude for Manufacturing plugin. The threshold sets how far apart two estimates of the same operation can be before the gap is flagged; deferring it applies a 15% default, labelled as not plant-set. The stale interval, given in days, is how old a cost or an actual can be before the plant stops trusting it.